**A design note that says nothing is kept**

While sketching a furniture-assembly help agent, a developer writes in the architecture notes, "Each job is throwaway, and nothing remains once it finishes." A reviewer asks whether that is true of the conversation record.

It is not true for Claude Managed Agents, which is in beta on the Claude API and Claude Platform on AWS. A session is a stateful resource, and its transcript persists until you delete it. The end of the job does not remove it. If the developer wants throwaway behavior, the application has to delete what it no longer needs.

The notes should also get the zero data retention (ZDR) status right. Managed Agents is not eligible for ZDR. The single exception is self-hosted Managed Agents under Legacy ZDR, so both conditions, self-hosting and Legacy ZDR, must hold for the exception to apply.